Explanations phrased in the RPG Maker editor's own terms are part of what one Claude marketplace listing promises to people with an MV or MZ project. The same listing says the help reaches the project's maps and events, its switches and items, its database and its plugins. That listing belongs to Living World Kit Lite for RPG Maker, published by oasis-b.